To spot changes in its message batch list, a genealogy site's Ruby monitor compares two fetched records attribute by attribute, then builds a hash by hand to write a snapshot. Each new attribute means editing both routines.

The Anthropic Ruby SDK makes both routines redundant. Parameter and response objects inherit from `Anthropic::Internal::Type::BaseModel`, which uses structural equality: if two API calls return the same values, `==` on the responses is true. The class also provides the helpers `#to_h`, `#deep_to_h`, `#to_json` and `#to_yaml`.

```ruby
anthropic = Anthropic::Client.new
first = anthropic.messages.batches.list(limit: 20).data[0]
second = anthropic.messages.batches.list(limit: 20).data[0]

puts(first == second)
puts(first.to_yaml)
```

The comparison prints `true` when both records carry the same values. For inspection during debugging, `BaseModel` supports pretty-printing of instances and of the classes themselves.